**A teammate says the User profiles page shows no link status for our customer, but I stored a `connection_id`. Did the link fail?**

Check your teammate's role first. For Linked billing, a beta feature of Claude Platform OAuth, the **Linked** status on your User profiles page in the Claude Console is visible only to members with the Admin role. Someone without that role won't see it even when the connection exists.

Have an Admin look for **Linked** on the customer's profile. Then open your OAuth app's **Overview** tab, where the customer should be listed under **Linked customers**. Compare the connection ID shown there with the `connection_id` that the code exchange returned and that you saved with the customer's record.